An account executive at a software company opens her laptop on Monday and sees customer calls spread across the whole week. She wants one document that prepares her for all of them, instead of researching each company the night before.

The weekly-prep-brief skill covers this need. It is part of the Common Room plugin, a partner-built plugin in the anthropics/knowledge-work-plugins GitHub repository, stored at `partner-built/common-room/skills/weekly-prep-brief/SKILL.md`. The plugin connects Claude to Common Room's MCP server and equips it with ten skills for common sales rep workflows. This particular skill generates a comprehensive weekly briefing for all of a rep's external calls in the next 7 days. She can start it by asking Claude to "prepare my week", which is one of its listed trigger phrases.